**Which HTTP call gets rid of a Claude batch?**

*Terse version: have a batch ID, want it gone. Method and path? Any preconditions?*

Send a `DELETE` request to the Message Batches API, Claude Platform's API for processing many Messages requests asynchronously, with the batch ID in the path:

```
DELETE /v1/messages/batches/{batch_id}
```

One precondition applies, and it concerns the batch's state. After processing has finished, you can delete the batch at any time. While the batch is still in progress, you have to cancel it first and delete it afterward. Cancellation might not take immediate effect, so poll the batch's status after canceling before you send the delete request.